**Q: When I change the theme or editor mode through `/config` in Claude Code, where is that saved? And can a project override my choice?**

Since Claude Code 2.1.119 (April 23, 2026), the choices made in `/config`, such as theme, editor mode, and verbose, have been written to `~/.claude/settings.json`.

That release also made them participate in the project/local/policy override precedence. In other words, they take part in the same layering as other settings, so a value at the project, local, or policy level can take the place of the one you saved through `/config`. If a `/config` choice doesn't seem to apply in one repository, look for the same setting at those levels.